**Is there an official Ruby option for Claude, and can it run tool loops for me?**

*I'm building a Rails app and want Claude to call some of my functions. Can I stay in Ruby, or do I need a Python sidecar? I also keep hearing about the Agent SDK.*

You can stay in Ruby for calls to the Claude API, because the Anthropic Ruby SDK supports it. For tool use, the SDK includes a tool runner, which is in beta and therefore sits under the beta namespace: `client.beta.messages.tool_runner()`.

The Agent SDK is a different matter: it is not yet available for Ruby. Plan your Ruby code around the Claude API client and the beta tool runner, and don't count on a Ruby Agent SDK being there today.